# Worked Example: OAuth and Webhook Keys for Two Zoom Apps

A developer is preparing `.env` files for two Zoom integrations and uses the environment variables hub in the Zoom plugin for Claude (found at `partner-built/zoom-plugin` in the anthropics/knowledge-work-plugins GitHub repository) to decide which flow-specific keys to add. The fragments below show only those keys, with placeholder values.

**App A uses a Server-to-Server OAuth flow and receives webhooks.** For the OAuth flow, the hub lists `ZOOM_ACCOUNT_ID`, so the developer opens Zoom Marketplace and copies the value from the Server-to-Server OAuth app credentials. For webhooks and event validation, the hub gives two names in a single entry, `ZOOM_WEBHOOK_SECRET` / `WEBHOOK_SECRET_TOKEN`, with one location: Zoom Marketplace -> Event Subscriptions -> Secret Token. The developer writes the Secret Token under the first name.

```bash
ZOOM_ACCOUNT_ID="your_account_id"
ZOOM_WEBHOOK_SECRET="your_secret_token"
```

**App B is a user-level OAuth app.** Here the key tied to the app type is `ZOOM_REDIRECT_URI`. According to the hub, this value is found in Zoom Marketplace under the OAuth redirect/allow list, so the developer takes it from there.

```bash
ZOOM_REDIRECT_URI="your_redirect_uri"
```

The two apps end up with different flow-specific keys because the hub associates the account ID with Server-to-Server OAuth and the redirect URI with user-level OAuth apps. If App B later needed webhooks and event validation too, the developer would again look under Event Subscriptions for the Secret Token.